# How to Log Session Lifecycle Events with TypeScript Agent SDK Hooks

This procedure turns lifecycle hook inputs from the TypeScript Agent SDK into log lines. Hooks are callbacks that the SDK runs at named events, and `HookInput` is the union of all their input types.

**1. Switch on `hook_event_name`.** Each member of the union has its own literal value, so a `switch` narrows the type.

**2. Record the session's `source` at `SessionStart`.** The value is `"startup"`, `"resume"`, `"clear"`, `"compact"` or `"fork"`. Every other field that `SessionStartHookInput` declares is optional: `agent_type`, `model`, `session_title`, `seconds_since_last_response`, `context_tokens`, `prompt_cache_likely_expired` and `estimated_cache_write_usd`. Give each one a fallback.

**3. Record both compaction events.** `PreCompact` and `PostCompact` inputs share a `trigger` that is either `"manual"` or `"auto"`. The `PreCompact` input has `custom_instructions`, which can be `null`. The `PostCompact` input has the `compact_summary` string.

**4. Record subagent starts.** `SubagentStartHookInput` declares `agent_id` and `agent_type` as required strings. No fallback is needed, even though `BaseHookInput` marks both as optional.

**5. Record the exit reason.** `SessionEndHookInput` has a `reason` of type `ExitReason`, a string taken from the `EXIT_REASONS` array.

```typescript
function lifecycleLine(input: HookInput): string | undefined {
  switch (input.hook_event_name) {
    case "SessionStart":
      return `start ${input.source} model=${input.model ?? "unknown"}`;
    case "PreCompact":
      return `compact ${input.trigger}: ${input.custom_instructions ?? "no instructions"}`;
    case "PostCompact":
      return `compacted ${input.trigger}: ${input.compact_summary}`;
    case "SubagentStart":
      return `subagent ${input.agent_id} (${input.agent_type})`;
    case "SessionEnd":
      return `end ${input.reason}`;
    default:
      return undefined;
  }
}
```

Call `lifecycleLine` from your hook callback and write any string it returns to your log.